Experiments, pre-release tests and live Claude API traffic can each run under limits suited to their stage. Live traffic gets full rate limits and monitoring, pre-production testing gets production-like limits, and exploratory testing gets lower rate limits. On Claude Platform this arrangement is built from three workspaces, named Production, Staging and Development respectively. A workspace is a unit inside an organization that can have its own members, API keys and resource limits while billing and administration remain centralized.